**ID formats in the Anthropic Terraform provider's REVIEW.md**

REVIEW.md in anthropics/terraform-provider-anthropic lists two identifier changes among the breaks that affect existing state. When the format of a resource's `id` changes, `Read` misses the resource, so it falls out of Terraform state and is created a second time. When the import ID format changes, the damage lands on `import` blocks and on runbooks, which both stop working.